**Q: I've always treated the system prompt as the home for state the model needs on each call. Is that wrong once prompt caching is involved?**

For text that changes between requests, yes. A changing status line belongs at the end of the newest user turn, after the last cache breakpoint (the marker that ends the cached prefix), so the earlier content can still be read from the cache. Anthropic compared the two placements on August 18, 2026, using a 25-token line in a 20-issue triage job on Claude Sonnet 5 with the 5-minute cache, three runs each. At the end of the newest user turn, a run cost $0.59 USD. At the front of the system prompt, it cost $4.24 USD. A later re-run gave $0.61 USD and $4.28 USD.